A product owner breaks large initiatives into stories and stories into small steps, and she asks how a tracker should display both levels. The Canopy build plan (`prompts/canopy/BUILD_PLAN.md`), which specifies a JIRA-like app in Anthropic's archived repository anthropics/riv2025-long-horizon-coding-agent-demo, handles it by issue type within the issue detail panel.

An Epic, the parent for stories, tasks and bugs, shows a child issues section. It lists the linked stories, tasks and bugs, displays a progress bar in the form "X of Y done", and provides a "Link issue" button. Stories, Tasks and Bugs show a sub-tasks section instead: an inline list with a checkbox to complete each sub-task, an "Add sub-task" input, and a progress indicator. Under the plan, she would link a story from its Epic's panel and add small steps from the story's own panel.